A hotel group's software team pays negotiated rates below list price. Its developer reasons that a $20 limit on a review-summarizing agent should last longer for them than for a customer paying full price, and is surprised when it does not.

Session budgets in Claude Managed Agents (beta, header `managed-agents-2026-04-01`) ignore contracted pricing. A budget is a hard spend ceiling checked against list cost, the total of the session's model tokens, web searches and running time priced at public list rates. With `"max_list_cost": {"amount": "2000", "currency": "USD"}`, the session pauses once the list-price total reaches $20, whatever the contract says, and the hotel group's billed spend at that point might be lower than $20.

The cap should therefore be chosen in list-price terms. If the summaries need more room, a session update with a higher `max_list_cost` resumes the paused work.